**Q: My understanding is that the built-in letter outlines in claude-for-legal's /demand-draft are only a fallback. Correct?**

Correct. The /demand-draft skill in Anthropic's litigation-legal plugin calls them soft templates and uses them only when no seed doc exists for the demand type, a seed doc being a template document listed in the plugin's `CLAUDE.md` configuration. There are five of them: payment demand, breach / cure notice, cease and desist, employment separation demand, and preservation demand. Each is a skeleton, meaning a list of headings and the content expected under them. They are not rigid forms, because the skill's instruction is "Deviate when the facts require."